# Troubleshooting vault credentials in Claude Managed Agents

Vaults store the credentials that Claude Managed Agents sessions use to reach outside services. The entries below start from the symptom.

**Creating a credential returns a 409.**
Another active credential in the same vault already holds that key. For MCP credentials the key is `mcp_server_url`, and for environment-variable credentials it is `secret_name`. If only the secret value has changed, update the existing credential.

**The credential saved without complaint, but the session reports an authentication error.**
No validation happens at storage time. A bad credential is first discovered at session runtime, where it shows up as an authentication error or an error from the downstream service. That error is emitted, and the session is allowed to continue, so a session that is still running does not prove that its credentials are good.

**A session update that adds a vault is rejected.**
`vault_ids` is accepted when the session is created. Session update does not support it yet, and requests that set the field are rejected. Create a new session with the required vaults listed in `vault_ids`.

**An `environment_variable` credential cannot be used with a self-hosted sandbox.**
This combination is unsupported. The secret is substituted into outbound requests at egress, and this credential type requires that egress to be managed by Anthropic.

**A vault already holds 20 credentials and another is needed.**
Twenty is the maximum per vault. The constraint applies to all credential types, MCP and environment-variable alike.